An eDiscovery vendor is writing an importer for a customer's Claude conversations. It drops any record that looks empty or odd, and reviewers now see conversations with silent gaps.

The Claude Compliance API labels such records. Each message from the local session messages endpoint (Claude Enterprise only, sessions on users' machines) has a `provenance` field describing how its content was captured. In the common case it is `null`, meaning verified content captured by the Claude API. Otherwise it is an object whose `type` marks the exception:

- `content_unavailable`: the content cannot be returned.
- `client_asserted`: client-supplied assistant history with unverified authorship.
- `synthetic_marker`: a record the endpoint generated itself.

The importer should keep these records and show them as present but unavailable or unverified, not as missing. It should also tolerate `provenance` types and reasons it does not recognize instead of failing on them.